**I'm fairly new to agents. I have a CSV export and I'd love Claude to analyze it and write me something readable. Is there a Managed Agents tutorial that does that?**

Try `data_analyst_agent.ipynb`, one of the applied Claude Managed Agents cookbooks in the anthropics/claude-cookbooks repository. It builds an analyst agent that takes a CSV and produces a narrative HTML report, using pandas and plotly. Working through it, you configure an environment and an agent, mount a dataset so the agent can reach it, stream the run as it happens, and then retrieve the artifacts the agent generated. Claude Managed Agents is Anthropic's hosted runtime, where an agent runs in a sandboxed environment.